Owen owns a garden center, and his app drafts customer replies with Claude on Claude Platform. A customer wrote only to ask about opening hours, and the draft ended with advice on watering. Owen never asked for that in his instructions.

The likely cause is in the examples in his prompt, the sample messages and replies that show Claude the wanted format and tone. Claude can copy anything the examples have in common, including patterns nobody intended. This is useful when every sample reply is short, because Claude's replies come out short too. It backfires with accidental habits: if all of a coffee roaster's sample replies ended with a brewing tip, Claude might offer a tip to a customer who didn't ask for one.

Owen finds that all four of his sample replies close with watering advice, so he takes it out.